Keeping fast mode on Microsoft Foundry during a migration from Claude Opus 5.5 means leaving that traffic where it is. On this platform, speed follows from the deployment a request goes to, and the `speed` request field is not what sets it. Traffic that can run at standard speed goes to a `claude-opus-5-6` deployment for Claude Opus 5.6. Traffic that needs fast mode stays on your `claude-opus-5-5-fast` deployment.